A loop that feeds Claude the same prompt again and again needs a way to finish. One ending is a chosen piece of text, called the completion promise, which stops the loop once Claude outputs it. The other is an iteration limit, which stops it when the count is reached. The options `--completion-promise` and `--max-iterations` set these, as shown below:

```
/ralph-loop "your prompt here" --max-iterations 10 --completion-promise "DONE"
```

These two stopping conditions govern loops run by Ralph Loop, a plugin in the Claude plugin marketplace.